**A teammate with `AnthropicReadOnlyAccess` on Claude Platform on AWS can open our vaults and webhooks. Does that mean she can see the secrets in them?**

No. The `Get*` and `List*` wildcards in that managed policy, and in `AnthropicInferenceAccess` and `AnthropicLimitedAccess`, show each vault and webhook but never vault credential secrets or webhook signing secrets. Two more things stay hidden: encryption key material and the header values of telemetry destinations.

The settings and records she can read include each agent and environment, every user profile in the account, registered encryption key ARNs and their metadata, the organization's telemetry destinations, and its usage and cost data. The organization's Activity Feed is readable as well, if the Compliance API is on.